**Q: How do I keep inference in the US on Claude Models on Google Cloud (Anthropic managed)? I figured I'd change a workspace setting once.**

You can't do it at the workspace level, because the workspace's geo settings are read-only on this platform. Use `inference_geo`, the data residency parameter, on the request. Its default is `"global"`, and US-only inference requires `"us"`:

```json
{ "inference_geo": "us" }
```

Include the field on each request that should run in the US, since a request that omits it gets the `"global"` default. US-only inference is priced at 1.1x on Claude Models on Google Cloud (Anthropic managed), so account for that multiplier in your cost estimates.